**Enterprise Frontier Safeguards wasn't on Microsoft Foundry yet as of December 2026, correct?**

Correct. When Anthropic posted its December 17, 2026 announcement about offering zero data retention with Enterprise Frontier Safeguards (EFS), it described Microsoft Foundry support as "coming soon." On that date EFS was in beta in four places: the Claude Platform, Claude Platform on AWS, Amazon Bedrock, and Claude on Google Cloud. Claude Platform on AWS and Amazon Bedrock were named as separate entries in that list. This reflects availability at the time of the announcement, when Foundry was the one named platform still pending.